**I always thought `read:compliance_org_data` was strictly for role and group metadata. A colleague says it can list plugins too. Who's right?**

Your colleague, on one condition: the Compliance API must be on. The scope is the Compliance API's scope for organization metadata (names, types, roles, and groups) and effective settings, as you remember. While the Compliance API is on, it also grants every `GET` endpoint of the Plugins API for Claude Enterprise organizations. A Compliance Access Key can therefore read plugins with no second key.

The grant stops at reads. It does not cover marketplace validation, which `read:plugins` or `write:plugins` grants, and it does not cover any write, such as uploading or deleting a plugin.